Oren builds software for a small brewery and wants a Kotlin program that asks Claude questions while using tools from a local inventory server. He assumed that one library would handle both conversations and cannot work out which object to create.

The Kotlin client in the Model Context Protocol (MCP) "Build an MCP client" tutorial holds two objects inside its `MCPClient(apiKey: String)` class. One calls Claude through the Anthropic Java SDK and is built with `AnthropicOkHttpClient`. The other is the MCP Kotlin SDK's `Client`, which connects to the MCP server and is given a name and version through `clientInfo`.

```kotlin
private val anthropic = AnthropicOkHttpClient.builder()
    .apiKey(apiKey)
    .build()

private val mcp: Client = Client(
    clientInfo = Implementation(name = "mcp-client-cli", version = "1.0.0")
)
```

Oren's inventory server must accept MCP protocol version 2025-11-25, because this client cannot connect to servers that accept only 2026-07-28.